During code review, Mei notices that a teammate's script, which copies secrets from a third-party secret manager for Claude Code's self-hosted Agent Proxy, writes straight into a home directory and echoes each token for debugging. She wants to know what the file handling should look like.

A root script that feeds the proxy on a VM has fixed rules for its files:

* Each value goes to `/run/agent-proxy-secrets/<id>`, where `<id>` is the id of the entry in the proxy's secrets file.
* The file has mode 600 and is owned by the proxy's account.
* The directory has mode 755 and is owned by `root:root`.
* The script first writes a temporary file in that same directory, created under `umask 077`, and then moves it into place.
* It never logs values.

Mei asks her teammate to change the path, add the temporary-file step, and delete the echo lines.